Datadog's Claude Compliance integration ingests audit logs from the Claude Platform into Datadog by way of the Claude Compliance API. Security teams get visibility into admin activity, API key lifecycle events, and authentication events across their Claude organization, for SIEM (security information and event management) and compliance use cases. On Claude Platform, the Compliance API provides activity feed events and does not include conversation content such as prompts and model responses.